Agent Skills, Claude's reusable packages of instructions and resources, load on demand. This sets them apart from prompts, which are conversation-level instructions suited to one-off tasks. Guidance placed in a Skill does not need to be written out again in every new conversation, because Claude brings it in when a request calls for it.